**Pre-approval is not restriction for skill tools in the Claude Agent SDK**

Listing `Read`, `Grep`, and `Glob` in a Claude Agent SDK query can look like a way to confine a skill to those three tools, but that is not the effect. A skill, defined in a `SKILL.md` file, uses the tools the session has. Naming the three means only that Claude doesn't pause for approval before using them, and the other tools aren't restricted by the list. This pre-approval list is the `allowedTools` option, spelled `allowed_tools` in Python, and it has no effect under the managed setting `allowManagedPermissionRulesOnly`.